**What authorized the transfer of a Claude Security scan project**

An ownership transfer of a Claude Security scan project can be authorized by being its prior owner, by administering the organization's security scanning, or by an all-projects capability like "Manage all projects" that covers every project in the workspace. The Claude Compliance API reports these as "owner", "organization_admin" and "organization_capability", plus "unspecified", in `access_via` on the `claude_security_scan_project_ownership_transferred` activity. With no project relationship involved, the field is left out. The "member" and "organization_share" values of the `claude_security_scan_project_asset_updated` activity do not occur here.